A developer who has a fixed eval for a Claude-powered app, and who wants to improve the app against it round by round, has a guided workflow available for that job. The app's code changes between rounds and the measurement does not. This practice is called hill-climbing on an eval, and the command that launches it is:

```
/claude-api hillclimb
```